The Zoom Chatbot API is the bot-type integration for Zoom Team Chat, and messages sent through it appear as sent by the bot. It requires the Client Credentials grant, `client_credentials`. Messages go to `POST https://api.zoom.us/v2/im/chat/messages`, and the scope `imchat:bot` is added automatically. The `build-zoom-team-chat-app` skill in the Zoom plugin of Anthropic's knowledge-work-plugins repository describes it this way, as distinct from the user-type Team Chat API.